**`input_transformations` in a streamed response**

`input_transformations`, the beta Messages API's list of removed blocks and blocks that failed a binding check (header `anthropic-beta: thinking-binding-controls-2026-08-01`), first arrives in the `message_start` event when you stream. A `message_delta` event may send the array again, in which case the last copy is the one to use. After a mid-stream server-side model fallback, that last copy holds the entries for the model that served the response.

```python
if event["type"] == "message_start":
    report = event["message"].get("input_transformations")
elif event["type"] == "message_delta" and event.get("input_transformations") is not None:
    report = event["input_transformations"]
```